The Finance plugin for Claude Cowork ships with `/financial-statements` and seven other close-week skills. It already knows how to read a variance table and frame the numbers for an executive audience, which makes it a starting point for turning a variance workbook into exec slides. The plugin is optional for that task. If an admin manages plugins and Finance isn't available yet, skip the installation, because the slide-building prompt works without it.